A platform engineer at a logistics firm has been asked to roll out Claude Code on Google Cloud to two hundred developers, and she is stuck: she has no usage history, so she cannot tell what limits each team should get. Should she wait until she can set them perfectly?

The claude.com article "Manage costs and demonstrate ROI for Claude Code on Google Cloud" (October 27, 2026) suggests a different approach. It describes its control → track → prove framework as a continuous loop. Control means guardrails that guide usage, track means seeing where spend goes, and prove means tying that spend to value. The method is to begin with reasonable defaults and then refine them by role and team as usage data arrives. Her first settings are a starting position that she adjusts once real numbers show how each group works.